**Access that depends on staying allowed**

A plugin version that failed its content scan can still be served to members, and made the served version, after it is allowed in claude.ai and while the Claude Enterprise Plugins API shows the scan as `warn`. That access can end. Once the version is no longer allowed, the newest completed scan's verdict is what gets reported, and members are cut off from a served version whose verdict is `fail` or `unknown`. The place to watch for this change is the version's `content_scan` object.